An inactive toggle for the Chrome extension in the desktop app's Connector settings calls for restarting or updating Claude Desktop. A link to Claude Code that won't establish calls for the same treatment of Claude Code. Before either of those, though, the starting point for any such connection failure is restarting or updating the Claude in Chrome extension.